An auction house is moving its lot-description generator from an ECS task to a pod on Amazon EKS. The old code asked AWS for a token addressed to Anthropic, and the engineer is unsure whether that recipient value changes in Kubernetes.

It stays the same. Workload Identity Federation (WIF) lets an AWS workload exchange a signed identity token for Claude API access, and both AWS paths use the audience `https://api.anthropic.com`. Only the place where it is set differs.

On the STS path, it is the audience passed to `GetWebIdentityToken`, shown here in Python with boto3:

```python
sts = boto3.client("sts", region_name="us-east-1")
resp = sts.get_web_identity_token(
    Audience=["https://api.anthropic.com"],
    SigningAlgorithm="RS256",
    DurationSeconds=300,
)
```

On the EKS path, it is the `audience` of the `serviceAccountToken` projection in the Pod spec, which sets the token's `aud` claim:

```yaml
- serviceAccountToken:
    audience: https://api.anthropic.com
    expirationSeconds: 600
    path: token
```